IP Author is a plugin listed in the Claude marketplace under the description "Patent search and analysis". It gives users a way to search and analyze two bodies of material: IP Author's global patent corpus, which the listing sizes at 183 million publications, and US prosecution data. According to the listing, the plugin's results are research support, not legal opinions, and should be reviewed by qualified counsel.